# Porting a Managed Agents prototype to the TypeScript SDK

A team that first tried Claude Managed Agents with cURL, or with another language's SDK, may be tempted to translate its calls word for word. That shortcut produces guesses. TypeScript class, method, namespace and field names should never be extrapolated from cURL request shapes or a different SDK. When a binding is unfamiliar, look it up in the TypeScript SDK repository or on the relevant docs page.

**Step 1: install and construct the client.** Run `npm install @anthropic-ai/sdk`, then:

```typescript
import Anthropic from "@anthropic-ai/sdk";

const client = new Anthropic();
```

With no arguments, the constructor resolves credentials from `ANTHROPIC_API_KEY`, `ANTHROPIC_AUTH_TOKEN` or an `ant auth login` profile. If the prototype had a key pasted into it, leave that behind. The `{ apiKey: "your-api-key" }` option is for cases where a specific key must be injected.

**Step 2: map the flow onto three beta calls.** `client.beta.environments.create` yields an environment, `client.beta.agents.create` yields an agent, and `client.beta.sessions.create` ties the two together through `environment_id` and `agent`. A session needs an agent that already exists, so `agents.create()` runs before any session is started.

**Step 3: port the environment and confirm it works.** The call takes a `name` and a `config`. This one asks for a cloud environment with limited networking that allows package managers and MCP servers:

```typescript
const environment = await client.beta.environments.create(
  {
    name: "my-dev-env",
    config: {
      type: "cloud",
      networking: { type: "limited", allow_package_managers: true, allow_mcp_servers: true },
    },
  },
);
console.log(environment.id); // env_...
```

An ID beginning with `env_` shows that the environment was created. Keep it for the session's `environment_id` field.